**Segment deep dives in Claude.ai sales reporting**

A segment deep dive is a follow-up in which a Claude.ai user, after reading a sales report from Claude, asks for a detailed analysis document on one area of interest. For the Enterprise segment, the request can have Claude break down performance by rep, identify which industries or company sizes convert best, and analyze the deal characteristics of the highest-value wins.